**What Anthropic receives when Claude Desktop reports a crash**

Memory dumps are never part of what a third-party (3P) Claude Desktop deployment sends to Anthropic. What does go out covers stack traces and error messages, which process crashed, why a startup failed, performance timings, and metadata on the version and OS. For identifiers, reports hold a random install ID plus the organization ID described under `deploymentOrganizationUuid`, and possibly a one-way digest of a session ID. Some settings, the inference provider for example, may appear as well. These reports make up essential telemetry, which `disableEssentialTelemetry` blocks.